**Where do the PHP and Ruby Claude clients look for credentials if I pass none?**

*We have services in both languages and several things configured on each machine. Which one wins?*

For the PHP and Ruby SDK releases that use Claude API version `2026-10-21`, a client built without a credential argument takes the first source that is set, in this order:

1. `ANTHROPIC_API_KEY`
2. `ANTHROPIC_AUTH_TOKEN`
3. the profile that `ANTHROPIC_PROFILE` names
4. the workload identity federation variables
5. the active profile on disk

Ruby's order matches its earlier releases. PHP's changed: older versions preferred the active profile over the federation variables. A PHP host that has both configured, with none of the first three variables set, therefore switches to federation after the upgrade.